Maintainers and contributors in the Model Context Protocol (MCP) project have routine administrative needs, and the project wants those handled through self-service. One group has the mission of making that happen by building and maintaining MCP's shared infrastructure and automation. That group is the MCP Infrastructure Working Group (Infrastructure WG), and its group type is Working Group.